**How to Start a Request in the Prior Authorization Review Skill**

These steps follow the opening of Intake & Assessment, the first subskill of the prior-auth skill for Claude Code in Anthropic's anthropics/healthcare repository.

**1. Supply the request details.** Step 1 asks for the member's name, member ID, date of birth (MM/DD/YYYY) and state abbreviation. For the requested service, give a type from Procedure, Medication, Imaging, Device, Therapy or Facility, plus a brief description and comma-separated lists of CPT/HCPCS procedure codes and ICD-10 diagnosis codes. Add the ordering provider's NPI, a 10-digit number. Clinical documentation can be pasted as notes, uploaded as a file or provided as a summary.

**2. Note the request ID.** The skill builds it from the member ID followed by a timestamp:

```
request_id = f"{member_id}_{timestamp}"
```

**3. Follow the parallel checks.** Step 2 directs Claude to run three MCP connector tasks at the same time for efficiency: the NPI lookup, the ICD-10 validation and the CMS coverage policy search. A status message appears before each call and another after it succeeds. For diagnosis codes, the opening message is "Validating diagnosis codes via ICD-10 MCP Connector..."

**4. Expect two passes over the diagnosis codes.** The skill lays out the pattern with empty lists standing in for the request's codes:

```python
# Batch validate all codes first
icd10_validate(codes=[])

# Then get details for each code (can be done in parallel)
for code in []:
    icd10_get_details(code=code)
```

A single call validates the whole batch. The per-code calls then fetch each description, billable status and chapter info, which are stored for policy criteria matching. The same connector has a third tool, `icd10_search_codes(...)`.